Planning a marketing campaign means settling what it should achieve, who it targets, what it says, which channels carry it, when content goes out, and how success is measured. In Claude Cowork, one skill writes all of this up as a complete brief covering objectives, audience, messaging, channel strategy, content calendar, and success metrics. That skill is `/campaign-plan`, which comes with the Marketing plugin.